Data bindings, data and settings each have their own update tool in one chart-making plugin for Claude: `flourish_update_visualisation_data_bindings`, `flourish_update_visualisation_data` and `flourish_update_visualisation_settings`. Alongside them sit one create tool, `flourish_create_visualisation`, and one duplicate tool, `flourish_duplicate_visualisation`. These five belong to the ten-tool list of the Flourish Connector, which according to its Claude marketplace listing creates visualizations in the user's Flourish account.